A developer at a transit-software company copies a sample chatbot prompt for Claude and pauses at a word wrapped in double curly braces. She wants to know where her colleagues' questions are supposed to go.

The sample is Anthropic's AcmeBot role prompting example, and it is a template. Its user turn begins this way:

```text
Here is the user query for you to respond to:
<user_query>
{{USER_QUERY}}
</user_query>
```

`{{USER_QUERY}}` is a placeholder that the end user's text fills. It sits between the XML tags `<user_query>` and `</user_query>`, which mark where the person's words start and stop. When a colleague types "Review the fare-engine RFC", that sentence takes the placeholder's spot, and the tags stay. The rest of the user turn, the interaction rules and the scenario guidelines, follows the closing tag, while the role itself is defined in the system prompt.